Switching from a single-organization key on Claude Enterprise to a key for the parent organization does not make Security posture reads go unrecorded. Whichever of the two keys calls the Compliance API endpoint `/v1/compliance/organizations/{organization_id}/security_posture`, one activity is written once the key, scope, and version checks have passed and no query parameter is present, and a failed call counts too. What to expect after the switch is an empty field: with a parent-organization key, `organization_uuid` holds `null`. The activity in question is `compliance_api_accessed`.